Before his startup builds on an open source tool for confining AI agents, a technical lead asks where it came from and how stable its interfaces are.

For Anthropic Sandbox Runtime (`srt`, in the repository anthropics/sandbox-runtime), the README labels the project a "Beta Research Preview". It was developed for Claude Code to enable safer AI agents, and it is being made available as an early open source preview to help the broader ecosystem build more secure agentic systems. On stability, the README warns that because this is an early research preview, APIs and configuration formats may evolve. For the lead, that means code that calls the library, and the settings his team writes for it, may need changes later. The project also says it welcomes feedback and contributions.